Staff at an auction house want to refuse some of Claude's "withdraw lot" requests from outside the tool's code. Their TypeScript agent uses the Claude SDK tool runner (beta), which yields each assistant message before the tools run.

Denying a call from the loop is called a take-over. The code inspects the tool call in the yielded message, then sends the assistant message and a `tool_result` for every call:

```typescript
runner.pushMessages({ role: "assistant", content: message.content }, { role: "user", content: toolResults })
```

If only the assistant turn is pushed, the tools still run. The number of turns should also be limited.

A port to another language needs care. In Python and C# the function still runs after a take-over, and Go has no take-over, so those three must gate inside the function and return a "user declined" result. The manual loop remains the recommended route for human approval.